A telecom operator generates one GitHub repository per customer network configuration, and a nightly job appends each new one to what Claude can write to. One night the list passes a thousand names and the job fails.

The job updates a Bundle's repositories through the Claude Tag API, in beta for Claude Enterprise organizations only. It got `repository_limit_exceeded`, status `400`, which has two messages:

```text
a list to which the update adds an entry holds at most 1000 entries; `owner/*` in `repositories` grants a whole GitHub organization
```

```text
the bundle would hold access in more GitHub accounts, or to more repositories in one, than a bundle can
```

The telecom job met the first limit. If write access to the entire GitHub organization is acceptable, a single `owner/*` entry in `repositories`, the write access list, can stand in for the individual names. In either case the list has to fit within the limits.